**What does Windows-MCP give an agent for driving the UI?**

Three kinds of tools make up the user interface (UI) automation toolset in Windows-MCP, the MCP server that enables Claude to interact with the Windows operating system. The first kind handles keyboard and mouse control. The second handles window management. The third captures the state of a window or of the UI. The Claude marketplace listing groups these under the heading "Rich Toolset for UI Automation". Separately, it names the individual tools, which include Click, Type, Move, Scroll, Shortcut, Screenshot and Snapshot.